**We reach Claude through a cloud platform instead of `api.anthropic.com`. Does HIPAA readiness still exist for us?**

It depends on which platform. HIPAA readiness is Anthropic's arrangement for organizations that handle protected health information (PHI).

- **Claude Platform on AWS:** it applies to the eligible features that this platform supports.
- **Claude Models on Google Cloud (Anthropic managed):** it likewise applies to the eligible features that this platform supports.
- **Claude in Microsoft Foundry:** this is an eligible service when you meet the HIPAA readiness requirements for Microsoft Foundry.

Similar-sounding partner-operated platforms are excluded. Amazon Bedrock and Claude Models on Google Cloud (Google managed) are not covered by Anthropic's HIPAA readiness, and their own compliance documentation applies.